Priya leads a regional sales team whose AI agent finishes each request but has no idea what the team is ultimately trying to reach. The goal lives in her head and in an old slide deck. Claude Academy's checklist for human-agent teams says to write down the north star and pin it where the agent can read it. A north star is an ambitious goal that can be measured. Priya might write "double renewals in the northern region by December" rather than "do better with customers." The division of labor is clear: people set the north star, and agents help work towards it. So Priya and her team choose the goal themselves, then pin it in the collaboration space that the agent has access to.